The frontend-design skill is a file of design guidance at `plugins/frontend-design/skills/frontend-design/SKILL.md` in the GitHub repository anthropics/claude-plugins-official. Its front matter, the metadata block at the top of the file, names it and states what it covers: visual design that is distinctive and intentional, for new UI and for reshaping existing UI, with help on aesthetic direction and typography.

```
---
name: frontend-design
description: Guidance for distinctive, intentional visual design when building new UI or reshaping an existing one. Helps with aesthetic direction, typography, and making choices that don't read as templated defaults.
license: Complete terms in LICENSE.txt
---
```